Vercel's Chat SDK dedupes processed message IDs through its state adapter. One consequence shows up when testing the Chat SDK × Claude Managed Agents quickstart by hand: replaying the same request with `curl` returns an empty assistant turn, because that message ID has already been processed. Each request needs a newly minted message `id`. The `useChat` hook, which the browser page uses, always mints one.